An overnight analyst leaves low-severity alerts for the morning shift and wonders how much an intruder could do in those hours. Anthropic's "Seven security projects for defenders to start now" (December 18, 2026) cited two measurements. In the fastest quarter of cases investigated by Palo Alto Networks Unit 42, attackers went from initial access to data exfiltration in 72 minutes. CrowdStrike found that in 2025 criminal intruders took 29 minutes on average to move from the first system they compromised to another, and the fastest took 27 seconds. The post contrasts these times with the many response plans that assume one incident at a time and a day or two to get organized. It warns that a low-severity alert can become a serious incident before anyone has opened the ticket.